Eight minutes after a Sentry alert went off, Claude had identified the root cause, and by the 93-minute mark the fix had merged. The incident illustrates an improved mean time to resolve issues at a startup whose head of engineering, Mike Chen, called Claude Tag "a brain that connects the dots across all our tools," supplying structure as well as speed. The startup is NavigateAI, featured in Anthropic's November 2026 Claude Tag guide for startups.